The Cloudinary Asset Management MCP Server has 23 tools named in its Claude marketplace listing. They cover uploading and editing assets (images, videos and files in Cloudinary), listing and search, folders, relations between assets, archives and backups, usage details, and transformations. Examples across those areas include `upload-asset`, `search-assets`, `create-folder`, `create-asset-relations`, `generate-archive`, `get-usage-details` and `transform-asset`.